A bare string cannot serve directly as the body of a user message when the Anthropic Go SDK talks to a Claude Managed Agents (beta) session. The string is assigned, unwrapped, to the `Text` field of `anthropic.BetaManagedAgentsTextBlockParam`. A pointer to that block fills the `OfText` variant of `anthropic.BetaManagedAgentsUserMessageEventParamsContentUnion`, and a slice of those unions becomes the `Content` field of `anthropic.BetaManagedAgentsUserMessageEventParams`.

```go
block := &anthropic.BetaManagedAgentsTextBlockParam{Text: "Summarize the repo README"}
content := []anthropic.BetaManagedAgentsUserMessageEventParamsContentUnion{{OfText: block}}
msg := &anthropic.BetaManagedAgentsUserMessageEventParams{Content: content}
```